Web search works for an agent that calls Claude through Google's Agent Platform, but web fetch does not, and neither do the other excluded server-side tools, advisor and code execution. A developer planning such an agent also has to do without programmatic tool calling, without Agent Skills, and without the MCP connector. Building on Claude Managed Agents isn't an option either. Each of these seven items is listed as not supported on Claude Models on Google Cloud (Google managed).